# Forum answer: "Can I swap the persona halfway through a message thread?"

> Our travel app runs Claude Sonnet 5.6 with thinking on a Messages API message thread (beta). After booking, we want a different system prompt. Our backends are Python, Ruby and Rust. How do we do it?

The running thread can't take it. `system` and `tools` are create-only: they go on the request that starts the thread and on no continue request. A new persona therefore needs a fresh create request, `"thread": {"type": "create"}`, holding the entire conversation plus the new prompt.

Watch the thinking blocks. Claude Sonnet 5.6 is one of the models on which changing `system` or `tools` makes earlier `thinking` and `redacted_thinking` blocks invalid, so that create request can come back as a 400. The others are Claude Sonnet 5.5, Claude Opus 5.6 and 5.5, Claude Haiku 5.5, Claude Fable 5.2 and 5.1, and Claude Mythos 5.2 and 5.1. Remove all of those blocks first. In Python, with your saved history as dicts:

```python
def without_thinking(blocks):
    return [b for b in blocks if b["type"] not in ("thinking", "redacted_thinking")]
```

The model then answers without its previous reasoning. If you use the SDK thread helper, start from its params with those blocks removed from `messages`, because a fork keeps them.

As for your backends, the helper, the `thread` parameter and the tool runner's `thread` option need Python `anthropic` 2.2.0 or Ruby 2.2.0 at minimum. The Rust SDK has the `thread` parameter and no helper, so that service builds its requests directly. For other readers, the floors are TypeScript `@anthropic-ai/sdk` 1.2.0, PHP 1.2.0, Go `github.com/anthropics/anthropic-sdk-go/v2` v2.2.0, Java 3.2.0 and C# `Anthropic` 13.2.0.